Input at $8 USD and output at $40 USD per million tokens are the base rates for Claude Fable 5.2, and Claude Mythos 5.2 charges the same. That is a drop from the $10 input and $50 output rates of Claude Fable 5.1 and Claude Mythos 5.1. For prompt caching on the two 5.2 models, a million tokens costs $10 to write to the 5-minute cache, $16 to write to the 1-hour cache, and $0.20 to read.